**Q: I assumed `ZOOM_UI_TOOLKIT_BASE_URL` is a required address that Zoom issues alongside my Video SDK credentials. Is that right?**

No, on both counts. In the UI Toolkit reference of the Zoom plugin, a partner-built Claude plugin in Anthropic's knowledge-work-plugins repository, `ZOOM_UI_TOOLKIT_BASE_URL` is an optional `.env` key. It holds the app base URL used by your token service, meaning your own server-side code that generates tokens for the browser. You supply the value yourself by setting it to your deployed app origin.

The values that you do look up at Zoom are `ZOOM_VIDEO_SDK_KEY` and `ZOOM_VIDEO_SDK_SECRET`. Those two are required for the Zoom UI Toolkit (Video SDK), and they are found under App Credentials for your Video SDK app in Zoom Marketplace.